**Q: One tool from an MCP server has a bad `x-mcp-header` value. Should my client throw out the whole tool list or just ignore the annotation?**

Over Streamable HTTP, neither. The `x-mcp-header` property mirrors a tool parameter into an HTTP header, and under the Model Context Protocol (MCP) specification version 2026-07-28, a client using the Streamable HTTP transport MUST reject any tool definition whose value breaks the constraints. Rejection means excluding that tool from the result of `tools/list`, so one malformed definition doesn't prevent the other valid tools from being used. The client SHOULD also log a warning giving the tool name and the reason.

Ignoring is an option on other transports: clients using stdio, for example, MAY disregard `x-mcp-header` annotations entirely.